**`/v1/compliance/organizations` and membership tracking**

`/v1/compliance/organizations` in the Claude Compliance API can track organization-membership changes over time when it is relisted periodically. Each pass should follow the `next_page` pagination token through every page. The Activity Feed also surfaces membership events, under four activity types: `org_deletion_requested`, `org_deleted_via_bulk`, `org_parent_join_proposal_created`, and `org_join_proposal_decided`.